**Mock interview: GitHub access for a Claude Managed Agents session in Java**

**Interviewer:** You have an agent, an environment and a vault. Using the Java SDK's beta client, start a session with one GitHub repository mounted.

**Candidate:** A single `create` call does it. The agent must already exist, so I pass its ID.

```java
var session = client.beta().sessions().create(SessionCreateParams.builder()
    .agent(agent.id())
    .environmentId(environment.id())
    .asyncTools(BetaManagedAgentsSessionAsyncToolsEnabledParams.builder().build())
    .addVaultId(vault.id())
    .addResource(BetaManagedAgentsGitHubRepositoryResourceParams.builder()
        .url("https://github.com/org/repo")
        .mountPath("/workspace/repo")
        .authorizationToken("ghp_your_github_token")
        .build())
    .build());
```

**Interviewer:** What is the vault doing there?

**Candidate:** A vault stores credentials, and in this setup it holds the GitHub MCP credential. The line `.addVaultId(vault.id())` attaches it to the session, on the same `SessionCreateParams` builder that mounts the repository.

**Interviewer:** Then why does a `ghp_` token also appear in the code?

**Candidate:** They are two separate settings. The repository resource, meaning the repository as mounted in the session, gets its GitHub token from `.authorizationToken(...)`. That value is set per repository, separately from the vault.

**Interviewer:** Suppose the task grows to cover a frontend and a backend kept in different repositories. Does the design need two sessions?

**Candidate:** No. One session can mount multiple GitHub repositories. I would build one `BetaManagedAgentsGitHubRepositoryResourceParams` for `https://github.com/org/frontend` and another for `https://github.com/org/backend`. Each has its own `url`, `mountPath` and `authorizationToken`.

**Interviewer:** In that version, which settings repeat?

**Candidate:** The token line repeats, once for each repository, along with the URL and mount path. The vault is attached on the session's builder rather than on a repository's builder.